Omar, a DevOps engineer at a logistics company, has written the team's Claude Code rules into `managed-settings.json` and needs the file to land in every engineer's Linux dev container. Claude Code reads managed settings from `/etc/claude-code/managed-settings.json` on Linux, so two Dockerfile lines put the file in place:

```dockerfile
RUN mkdir -p /etc/claude-code
COPY managed-settings.json /etc/claude-code/managed-settings.json
```

During review, a colleague asks what stops someone from deleting those lines in a later commit. The Dockerfile lives in the repository, so anyone with write access can change or remove the step. If Omar is comfortable with that, the copy approach works. If he wants the policy kept out of the repository, he should deliver managed settings through server-managed settings instead.